A student named Leo has just cloned a classmate's repository and wants to hand Claude Code a few background tasks there. He runs the command below, and instead of a list of sessions he sees a question about trusting the directory.

```bash
claude agents
```

That's expected. The command opens agent view, Claude Code's research-preview screen for background sessions, but when the workspace trust dialog hasn't been accepted for the directory yet, Claude Code shows it first. It is the same dialog that plain `claude` shows.

Leo has two choices. Accepting saves trust for the workspace and continues into agent view. Declining makes Claude Code exit without opening agent view, which explains why the screen never appears for someone who says no.